**"Extensions are disabled on this device"**

Seeing "Extensions are disabled on this device" in Claude Desktop, after opening claude.ai/desktop/settings/desktop/extensions (the **Extensions** page in **Settings**) in a managed computer's browser, tells an administrator that extensions are off. The next test, run only after that one succeeds, is claude.ai/desktop/settings/desktop/developer, the **Local MCP servers** settings, which should bring up a notice that developer MCP servers are disabled on this device. Neither message reveals the setting responsible. The first result is the check for the Claude Desktop policy key `isDesktopExtensionEnabled`, and the second is the check for `isLocalDevMcpEnabled`.